A mobile developer named Tomás was deciding whether to add another plugin to his setup. Before installing anything, he asked a simple question: what was a tool for tending project notes supposed to achieve, beyond producing tidier files?

The marketplace listing for the CLAUDE.md Management plugin states the aim directly: "Keep your project memory fresh and effective." Project memory here means the CLAUDE.md files in a repository, and the listing says the point of maintaining them is that Claude has the context it needs to work efficiently in the codebase. Two tools serve that purpose. The `claude-md-improver` skill audits the quality of existing CLAUDE.md files, and the `/revise-claude-md` command captures learnings at the end of a session. For Tomás, the first addresses notes with gaps and the second addresses knowledge that never got recorded.